Stewdio's visual editor is where users of the Stewdio plugin for Claude refine what they first described to Claude. The plugin's Claude marketplace listing says the editor offers precise control for adjusting colors, typography, layout, animation timing "and much more." The listing also says that users can preview their work as they edit it.